A sales operations manager assembles status notes, preps quarterly customer meetings and passes closed deals to the account team, all by hand. He wants help with these and is unsure which channels and systems to start with.

Claude Tag is Claude added to a Slack channel, with connectors that link it to a team's tools. Anthropic's Claude Tag guide for startups (November 13, 2026) gives an example setup for the use case it calls reporting and handoffs:

- **Channels:** #sales-pipeline, #customer-handoffs, #standup-summary and #qbr-prep.
- **Connectors:** Notion, Google Drive, Gong, Salesforce and Gainsight.
- **Threads and routines:** an end-of-day status draft, a pre-QBR brief and a deal handoff.

QBR stands for quarterly business review. His three chores match the three listed threads and routines, so he could begin with #customer-handoffs for closed deals and #qbr-prep for the quarterly meetings.